The `--side` flag of the cold-start-interview skill, in the commercial-legal plugin of Anthropic's anthropics/claude-for-legal repository, takes `sales` or `purchasing` and serves two cases. The first is a user who picked "both" at setup and wants to build the second side of the playbook now. The second is a user who wants to rebuild one side without disturbing the other.

```
/commercial-legal:cold-start-interview --side purchasing
```